A ticket reaches Tomasz, who administers Claude for a small consulting firm: the partners want Claude to summarize prospect calls recorded in Gong. The Gong admin has sent him a single string labeled "access key." Tomasz figures one token is all an API ever needs and opens the connect form.

One value isn't enough here. The credential type for the Gong connector in Claude Tag is HTTP Basic, and both the access key and the access key secret are required. Tomasz needs to go back to the Gong technical admin, who generates the pair, and ask for the secret too. In the form, the key goes in **Claude's access key** and the secret goes in **Claude's access key secret**. He reaches the form through **Organization settings > Claude Tag > Claude's connectors**, then **Add**, then **Gong**.